When a landscaping company's upload form reports a name clash, staff want a link to the plugin that already holds the name. The developer was about to list every plugin and search.

The error from the Plugins API for Claude Enterprise can supply it. Errors use the standard Claude API shape, and where one status has several causes that need different handling, `error.details.error_code` names the cause. `error.details.plugin_id` or `error.details.plugin_version_id` appears when a plugin or version is involved:

```json
{
  "type": "error",
  "error": {
    "type": "invalid_request_error",
    "message": "...",
    "details": {
      "error_code": "plugin_name_taken",
      "plugin_id": "plugin_01Hq3vX8kZcN2mB7pR4tY9wL"
    }
  },
  "request_id": "req_018EeWyXxfu5pfWkrYcMdjWG"
}
```

The form links to `plugin_id` when it is present; when it is absent, staff upload under another name. The form also displays the top-level `request_id`, which is the value to quote when contacting support.